**Why does every Claude API agent example with custom tools have a loop in it? I'd have guessed a single call would be enough.**

Claude can't run your application's code, so one call can't cover both the request for a tool and the use of its output. Each tool call is a round trip: Claude asks for an operation, your application executes it and reports back, and Claude continues from the result. Your code drives that cycle, which is called the agentic loop.

The requirement covers every client-executed tool. That includes user-defined tools, whose schemas you write, and Anthropic-schema tools (`memory`, `bash`, `text_editor`, `computer`, `browser`), whose schemas Anthropic publishes but whose operations your application runs.